**We ask Claude dozens of questions a day about the same hefty product catalog PDF, base64-encoding it every time. Is there a better way?**

Yes: upload it with the Files API and reference it by its `file_id`. That route is meant for large PDFs and ones you use repeatedly, and it keeps request payloads small. In the Python SDK, the upload looks like this:

```python
client = anthropic.Anthropic()

with open("/path/to/catalog.pdf", "rb") as f:
    file_upload = client.files.upload(file=("catalog.pdf", f, "application/pdf"))
```

Base64 suits a PDF on your local system or one without a URL, and a PDF hosted online can be referenced by its URL. Confirm that your platform accepts `file_id` sources first, since some, such as Amazon Bedrock, take base64 only.